**Your account uses `global.anthropic.` profiles, and the server sends something else**

On Amazon Bedrock, a self-hosted Claude Managed Agents server targets one family of inference profiles by default: the cross-region ones whose IDs start with `us.anthropic.`. It reaches them by prepending that text to every model ID that agents name. To have it prepend `global.anthropic.` instead, leave the agent definitions alone and give that value, trailing dot included, to `model_id_prefix` in the `inference:` block of the settings file.